One parent-organization key covers verification of the Access Transparency transparency log for every enrolled child organization. The log, currently in beta and read through Anthropic's Compliance API, is an append-only signed record of Access Transparency events, and each child has a log of its own. Requests made with the parent's key pick a child's log by passing `organization_id`. The single key does not collapse the work into a single check: every child still needs a separate verification that keeps its own state.